**Change request form, filled in: longer shutdown delay on Kubernetes**

*System:* self-hosted Claude Managed Agents, installed with the server Helm chart.

*Change:* set `server.shutdown_delay` to `30s`, so that a server keeps serving for 30 seconds after a stop signal.

*File to edit:* our Helm values file. On Kubernetes, the chart's `server.config` value is the server's YAML settings file, so the edit goes there. While the file is open, the reviewer confirms that any text resembling a number or a boolean has quotes around it, as in `"0123"`. Unquoted, such text might keep the server from starting, or Helm might alter it and report nothing.

*Archive to use:* the one for the release that is installed now. A newer archive is out of scope for this ticket. The chart deploys the image of its own release unless our values set `image.tag` or `image.reference`, so a newer chart could upgrade both servers and database, skipping the backup that an upgrade calls for.

*Commands,* run from the archive's top directory:

```bash
# Add every values file and --set value now in use to this first command
helm upgrade cma-server kubernetes/server/chart --namespace cma-server --wait

kubectl -n cma-server rollout restart deployment -l anthropic.com/role=server
kubectl -n cma-server rollout status deployment -l anthropic.com/role=server --timeout=5m
```

*Precondition:* the implementer lists all values files and `--set` values that the servers run with today, and attaches the list to this ticket. Helm can drop whatever the command omits.

*Failure plan:* the implementer stays available until the status command reports a result. Should the new servers fail to start, the fix happens immediately, not the next morning. The old servers hold on to the previous settings only until they restart.